Starting Claude Code offline can leave it without your organization's policy loaded on the machine, which keeps Remote Control (continuing a local session from another device) off. The wording of the error depends on the version. Releases before v2.1.281 reported this state as "Remote Control is disabled by your organization's policy", the same text used for a real policy block. From v2.1.281 on, the message is "Couldn't verify your organization's policy for remote control".